# What the Zoom Cobrowse SDK offers: annotations and masking

Anthropic's knowledge-work-plugins repository on GitHub contains a partner-built Zoom plugin, a Claude plugin for planning, building and debugging Zoom integrations. One of its skills, cobrowse-sdk, carries a features reference for the Zoom Cobrowse SDK. That reference describes the SDK's features as serving privacy, collaboration and customization, and it covers four topics: annotations, privacy masking, Bring Your Own PIN (BYOP) and session control. This passage treats the first two, which both concern what an agent can do with or see on the shared screen.

Annotations let agents draw and highlight on the shared screen. A developer switches them on through the options object given to the `ZoomCobrowse` constructor, where a `features` entry sits beside `sdkKey` and `token`:

```javascript
const cobrowse = new ZoomCobrowse({
  sdkKey: SDK_KEY,
  token: token,
  features: {
    annotations: true
  }
});
```

The reference names four annotation tools. Pointer highlights the cursor position, and Draw allows freehand drawing. Highlight lays down a transparent highlight, while Arrow points to elements.

Privacy masking works in the other direction. Where annotations give the agent a means of marking the screen, masking hides sensitive information from the agent. The plugin's reference shows two ways to apply it. In the first, a data attribute is placed on individual HTML elements. In the second, a list of CSS selectors is supplied in the constructor options, the same place where annotations are enabled.